A job built on the Claude Platform `ant` CLI lists resources from a workspace nobody expected, or runs with a credential other than the intended one. The first thing to find out is which credential source and which workspace the CLI settled on. Both appear on rows labeled `(active)` in the report that `ant auth status` prints. Read that report yourself, and keep its exit status out of script logic, because the command describes the current state without checking health.